Strict tool use, the Claude API feature turned on by setting `strict: true` on a tool, has a guide in which two topics describe only models later than Claude 5.5. They are titled "When a call doesn't match" and "Streaming strict tool calls". Claude Mythos Preview and models versioned 5.5 or lower, such as Claude Fable 5.2, are outside their scope. The warning given there about when to run tool calls is different: it applies to all models.